support@anthropic.com and Anthropic sales cover different Claude API inquiries. The support address is where additional questions about pricing go. A trial for an enterprise evaluation is a separate matter, discussed with the sales team through claude.com/contact-sales. The Claude API has no self-serve trial, so enterprise evaluators who want a trial raise it with sales.